**Q: I keep seeing "client-side fallback" in Claude SDK discussions. What is it, and are the Fable and Mythos models included?**

It's a beta feature for refused requests: you list models, and the SDK retries a refused request on them. Fable and Mythos are both supported, along with three other families. The twelve model IDs are:

- Fable: `claude-fable-5-2`, `claude-fable-5-1`, `claude-fable-5`
- Mythos: `claude-mythos-5-2`, `claude-mythos-5-1`, `claude-mythos-5`
- Opus: `claude-opus-5-6`, `claude-opus-5-5`, `claude-opus-5`
- Sonnet: `claude-sonnet-5-6`, `claude-sonnet-5-5`
- Haiku: `claude-haiku-5-5`

The retries come from a middleware on the SDK client, and they apply to calls made with the beta Messages method, such as `client.beta.messages.create`.